The `slash-command-test` command, from the chief_of_staff_agent example in Anthropic's claude-cookbooks repository, has a body that is a single line of prompt text placed after the YAML frontmatter:

```markdown
Reverse the following sentence word wise: $ARGUMENTS
```

`$ARGUMENTS` is a placeholder for a sentence that takes its position in the prompt. The instruction asks Claude to reverse that sentence "word wise", which means reversing the order of its words. The file holding this prompt is `.claude/commands/slash-command-test.md`, under `claude_agent_sdk/chief_of_staff_agent`.